**Leaving unwanted events out of a history request**

A developer debugging tool behavior in a Claude Managed Agents session has little use for the messages and status changes in between. The beta API can return just the kinds of event that matter, here the agent's tool calls and their results. You name those event types when you request the session's past events. With the Python SDK, the names go in the `types` filter.

```python
events = client.beta.sessions.events.list(
    session.id,
    types=["agent.tool_use", "agent.tool_result"],
)
for event in events.data:
    print(f"[{event.type}] {event.processed_at}")
```